"Scaffold a new page in my Extend app", "Add a business object" and "Fix this WQL query" are sample requests that a developer can give Claude after opening a Workday Extend project in VS Code or Cursor. Each one simply describes the change wanted, and they apply after the Workday CLI, the IDE extension and the plugin are installed. These examples come from the Claude marketplace listing for the Workday Developer Agent plugin for Claude Code.